"Claude Browser" is an MCP server name that Claude Code reserved in version 2.1.205, alongside the name "Claude Preview". The reservation was made ahead of a pane rename in Claude Desktop. Its effect is that MCP servers configured by the user can no longer register under "Claude Browser" or under "Claude Preview".